**Who tells the customer about a disconnect**

A support lead at an event planning platform disconnected a venue in the Claude Console. The venue's finance contact complained that nobody had told them, although another venue had received an email after a scripted disconnect.

In Claude Platform OAuth Linked billing (beta), Anthropic's notification depends on how you unlink, that is, end the customer's connection:

| How you unlink | Email from Anthropic |
| --- | --- |
| Back end, through `auth.claude.com` | Yes, to the customer's Admin and Billing members |
| Back end, through the Claude API | Yes, to the customer's Admin and Billing members |
| Claude Console | No |

Even on the back-end routes, Anthropic gives no guarantee that the email is sent or that it arrives. The platform should send its own notice every time it unlinks a venue, whichever route it uses.